A workspace administrator at a publishing house is updating the staff handbook. Editors now begin by chatting with Claude and end up having it rework manuscript files, and she wonders whether she must describe two separate places to find, share, and export that work.

One description is enough. In the new unified Claude experience, which Enterprise admins see as Chat and Cowork unified, a chat moves into a Cowork cloud session when a task needs agentic work, but it remains the same conversation, and that conversation stays on record. Chat history, sharing, export, the Compliance API, and the organization's data retention setting all work from the conversation.

The feature isn't yet available for organizations that use zero data retention (ZDR), the HIPAA-ready configuration, or customer-managed encryption keys (CMEK).